Before launching a contract-drafting tool, its developer wants to know whether she needs separate code paths for changing Claude's instructions partway through a chat. Her tool uses only models with preserved thinking, where earlier reasoning stays valid only while the history before it is unchanged.

The feature that fits is the mid-conversation system message, a `role: "system"` entry added to `messages` after the newest user message:

```json
{ "role": "system", "content": "Use the short-form template from now on." }
```

Availability depends on both platform and model. On the platforms that accept mid-conversation system messages, every model with preserved thinking accepts them, so one code path covers her models there. She still has to confirm that her platform is one of those. Switching to a model that takes no system messages needs different handling; a reminder, for example, goes in a text block in the user message.